**Decision guide: `OfContainers` or `OfString` for a Claude API container in Go**

In the Anthropic Go SDK, `anthropic.MessageNewParams` has a `Container` field that loads Agent Skills or points a request at an existing container. Its type is the union `anthropic.MessageCreateParamsContainerUnion`, which has two variants, `OfContainers` and `OfString`. Neither is beta, so both go on `client.Messages.New`. The choice depends on whether skills are involved.

| Situation | Variant | What to put in it |
|---|---|---|
| First request that loads skills | `OfContainers` | `Skills` |
| Later request on a container with skills | `OfContainers` | `ID` beside the same `Skills` |
| `pause_turn` continuation, no skills | `OfString` | the container id |
| Keeping files across requests, no skills | `OfString` | the container id |

For a first request with skills, wrap a `[]anthropic.SkillParams` slice, here called `skills`, in `ContainerParams`:

```go
Container: anthropic.MessageCreateParamsContainerUnion{
    OfContainers: &anthropic.ContainerParams{Skills: skills},
},
```

When returning to that container, stay with `OfContainers` and add the id. The follow-up also declares the code execution tool again and sends the history, including `response.ToParam()`, ahead of the new user message. With `next` as the follow-up's `MessageNewParams`, built with the `Container` value above, and `response` as the earlier reply:

```go
if response.Container.ID != "" {
    next.Container.OfContainers.ID = anthropic.String(response.Container.ID)
}
```

The check is there because `response.Container.ID` is `""` when a response has no container.

If no skills are in use, the id travels alone in the string variant:

```go
Container: anthropic.MessageCreateParamsContainerUnion{OfString: anthropic.String(id)},
```

Here `id` is the container id taken from the previous response.